**The `Waiting for API response` banner in Claude Code**

`Waiting for API response · will retry in … · check your network` is a Claude Code banner meaning that at least 20 seconds have passed with no data received for a request. It does not report a failure, because the request is still pending. Its countdown ends at the moment Claude Code aborts the stalled connection. Versions before v2.1.185 showed a differently worded banner after 10 seconds.